**How do I decide what to put for `audience` when my Google Cloud workload asks for a token to use with the Claude API?**

Use the value you register on the Anthropic side. In Workload Identity Federation (WIF), the federation rule has an `audience` field under `match`, and the token request should name that same string, for example `https://api.anthropic.com`.

You supply it as `audience=https://api.anthropic.com` in the metadata server query string, or as `--audiences="https://api.anthropic.com"` with `gcloud auth print-identity-token`. To confirm what you received, decode the Google-signed token and read its `aud` claim (other claims omitted here):

```json
{
  "iss": "https://accounts.google.com",
  "aud": "https://api.anthropic.com"
}
```

The requested audience appears there as `aud`, which you can compare with your rule.